**Q: Hi, we're planning a Claude Managed Agents project and would like to host the sandboxes ourselves. We have accounts on AWS, Google Cloud and Azure. Where can this run?**

For that combination, use the first-party Claude API or Claude Platform on AWS, the Anthropic-operated offering. Those are the only two platforms with self-hosted sandboxes, which are in beta on both.

Managed Agents itself reaches one platform further. It is in beta on the Claude API, Claude Platform on AWS and Amazon Bedrock. The Bedrock version uses a different SDK client, has fewer features, and doesn't support self-hosted sandboxes. Google Cloud Vertex AI and Microsoft Foundry support neither Managed Agents nor self-hosted sandboxes.